After four days away at a trade fair, the owner of a catering business comes back certain that she has left someone hanging. She needs to know who wrote last, what they said, and who has been ignored the longest.

In the Lead Follow-Up for GoHighLevel plugin, made by MakeBox and listed in the Claude marketplace, the skill for this is `find-waiting-leads`. It finds GoHighLevel leads who are waiting for an answer. For each lead it gives the last message and how long the person has waited.

The skill is meant for questions about who is waiting, whom the user forgot to answer, or unanswered messages. The caterer can ask Claude, "Who did I forget to answer?" The last message reminds her what each client asked, and the waiting time lets her decide whom to answer first.